**Decision guide: does this job call for Claude's computer use?**

Computer use gives Claude control of a desktop environment so that it can operate a computer as a human does. The questions below help decide whether a task fits it.

*Do you need the task performed, or only explained?* An explanation or generated code needs no desktop control. Computer use matters when Claude should carry out the work itself.

*Does the work happen on a screen?* With computer use, Claude can see the display through screenshots, click links and buttons, enter text in forms and applications, and switch among browser tabs and applications. A process with several steps that requires visual feedback falls within those abilities.

*Is it one of the natural fits?* Automating a repetitive workflow and exploring a complex application both suit the feature. Quality assurance (QA) testing is an especially valuable use, since someone has to work through a user interface and confirm that it behaves as expected.

*Will the same checks be needed again?* For QA, the key advantage has two parts. Claude can catch issues that a person might miss during manual testing, and it can repeat the same tests consistently every time the code changes.

*Can someone review the outcome?* Plan for that step before choosing the feature. When a run finishes, read Claude's findings and verify the important results manually.

If the answers point toward computer use, always run it in an isolated environment.